In three narrow cases, Anthropic can hold on to specific records from Claude Platform, including for an organization that has brought its own encryption key. The customer's key doesn't protect what is kept this way; Anthropic's key does. Among the exclusions from customer-managed encryption keys (CMEK), this category goes by the name preserved records.